The customer-inquiry-intake skill in Anthropic's Claude for Manufacturing plugin states its principle for customer drawings in one line: "Drawings are read, never inferred from". The skill also covers the case of a drawing supplied as an image with no dimensional text. There it tells Claude to extract what is visible and to mark the line for human review.